A "save all" button in a construction firm's admin grid fires one request per edited cell at once. When an admin edits five crews' access to the same estimating plugin, a couple of cells often fail to save.

Those requests are installation-setting writes in the Plugins API, sent to `POST /v1/organizations/plugins/{plugin_id}/installation_settings/{target}`. When several writes for one plugin arrive at the same time, the server handles them one after another and can answer some with `503` instead of applying them. That `503` carries `x-should-retry: true`.

Group the edits by `plugin_id` and send each plugin's writes one at a time. If a write still gets this `503`, it is safe to repeat: wait a second or two, then send it again.

The writes need an Enterprise Admin API key with `write:plugins`. Only Claude Enterprise organizations have the API; Claude Console organizations and those with HIPAA readiness enabled do not.